`anthropic` is both the name given to pip and the name imported in Python when working with the Claude API. The package installs with one command:

```bash
pip install anthropic
```

After that, two lines produce a client:

```python
import anthropic

client = anthropic.Anthropic()
```

Because the constructor receives no arguments, it resolves credentials from the environment. This form is preferred for local development, and it avoids hardcoding an API key in the program.